**An Owner already revoked a mystery CA on our Claude Enterprise MCP tunnel. Case closed?**

Only if someone can explain where it came from. When nobody can account for a certificate authority (CA) listed under **Certificates** on the tunnel's page, work with an Owner through the procedure for revoking an unused certificate. It begins by ruling out the possibility that the entry is an old CA that one of your installs still serves.

If the CA remains unexplained after that check, also follow the procedure for responding to a compromised MCP tunnel. That second procedure applies even though the Owner has revoked the CA.